**What exactly is a federation rule in the Claude API, and if mine covers several workspaces, does one token work across all of them?**

A `FederationRule` is an authorization rule that binds an external OIDC identity to Anthropic. When an identity is exchanged, the rule evaluates its match conditions and mints an OAuth access token for the resolved target, which is currently always a service account.

That token is scoped to a single workspace, one in which the rule is enabled, so it doesn't span several. When the rule is enabled for more than one workspace, the caller picks which one at exchange time. This `FederationRule` object is also what you get back from the Update Federation Rule endpoint, `POST /v1/organizations/federation_rules/{federation_rule_id}`.